**Claude is supposed to send `location` as a string to my weather tool. If a streamed call arrives without it, or with a number, does my handler crash? (TypeScript, tool runner, Zod)**

A call like that never reaches your handler when the tool is built with `betaZodTool`. The tool runner in Claude's TypeScript SDK (`client.beta.messages.toolRunner`) compares every tool input with the Zod schema first and calls `run` only on input that passes. This matters during streaming because the parser is tolerant and can let through input with missing or mistyped fields.

```typescript
import { betaZodTool } from "@anthropic-ai/sdk/helpers/beta/zod";
import { z } from "zod";

const getWeather = betaZodTool({
  name: "get_weather",
  description: "Get current weather for a location",
  inputSchema: z.object({ location: z.string() }),
  run: async ({ location }) => `72°F and sunny in ${location}`,
});
```

Two limits apply. A truncated input can still satisfy the schema, so check each turn's `stop_reason`. Tools defined with `betaTool()` and JSON Schema get no runtime validation from the runner.